An engineer at a 3D-printing shop has started sketching home-made functions so an assistant can run shell commands and write files while it prepares small conversion scripts. Before finishing them, he wonders whether something ready-made exists.

It does. In Claude Managed Agents, which is in beta, listing the tool type `agent_toolset_20260401` in an agent's `tools` enables the prebuilt agent tools: bash, file operations, web search and more. An agent is the definition of a model, system prompt and tools.

The set is broader than his task, and an agent should receive only the tools it needs. Writing conversion scripts involves no web use, so he disables web search and web fetch. In the Python SDK, the entry in `tools` reads:

```python
{
    "type": "agent_toolset_20260401",
    "configs": [
        {"name": "web_search", "enabled": False},
        {"name": "web_fetch", "enabled": False},
    ],
}
```

Bash and the file tools remain available.